**Am I right that Walleye Capital tests models on its own code and data instead of leaning on public scores?**

Yes. The hedge fund builds its evals on the same kind of tasks its researchers work on, in the same environment they use. Tasks range from routine data analysis to alpha modeling and portfolio optimization, and the agent works in a real checkout of Walleye's code with access to real market data. Frank Corrao, Head of Central Equity Quant Research Engineering at Walleye Capital, explained the reasoning in Anthropic's article "How to evaluate new models": "Public benchmarks can't tell us much here, because they don't run against our data, our code, or our conventions."